Global Premier Partner is the top tier of Anthropic's Claude Partner Network. Reaching it requires 1,000 certified practitioners. Anthropic stated both the tier's rank and this requirement in its October 21, 2026 announcement that HCLTech, a global technology company, was joining the Claude Partner Network at the Global Premier level.